**Q: I assume the editing part of the Form Creator plugin is limited to question text, and I'd still have to open Jotform to change conditions or the look of the form. Is that so?**

No, its reach is wider than wording. The `edit-form` skill in Form Creator, a Claude marketplace plugin for Jotform forms, changes an existing form in several ways according to its listing. It can add, remove or reword questions and fields, and it can also change the form's conditions, design, settings or notifications. The listing adds that the changes can come from an uploaded file, so an edit does not have to be spelled out entirely in a typed request. The skill applies to forms you can access through your connected Jotform account.